**Q: PK/PD content in the clinical-trial-protocol skill: which parameters?**

The pharmacology part of the Drug Background, in the clinical-trial-protocol skill of Anthropic's healthcare plugin, covers pharmacokinetics (PK) and pharmacodynamics (PD). Both carry the condition "if known".

Pharmacokinetics is organized under four headings:

- Absorption: bioavailability and Tmax (time to peak concentration)
- Distribution: Vd (volume of distribution) and protein binding
- Metabolism: CYP enzymes and metabolites
- Excretion: t1/2 (half-life) and renal or hepatic elimination

Pharmacodynamics is covered as dose-response, time course and target engagement. This part has a 40-line target and appears only in protocols for drugs and biologics.